**`applyFlagSettings({effortLevel})` and `'max'`**

`applyFlagSettings({effortLevel})` in the Claude Agent SDK for TypeScript had its TypeScript type widened in version 0.3.214 to accept `'max'`:

```ts
applyFlagSettings({ effortLevel: 'max' })
```

The change concerned the type only. The runtime already supported `'max'` as an effort level before that release, and 0.3.214 brought the declared type in line with it.